**Where do Claude Tag Bundles live in Anthropic's API, and what makes up a Bundle?**

Claude Tag Bundles belong to Anthropic's beta organization API and are managed under the path `/v1/organizations/claude_tag/bundles`. The Bundle itself has a name, a description and instructions. What it grants is handled through separate endpoints: there are endpoints for its Plugins, its GitHub repositories, its credentials and its domains, each nested under the Bundle's identifier.

```
/v1/organizations/claude_tag/bundles/{bundle_id}/plugins
/v1/organizations/claude_tag/bundles/{bundle_id}/repositories
/v1/organizations/claude_tag/bundles/{bundle_id}/credentials
/v1/organizations/claude_tag/bundles/{bundle_id}/domains
```

To rename a Bundle or edit its instructions, you address the Bundle directly. To work with what it grants, you use one of those four nested paths.